A brand director has a concern about websites that differ for each visitor: if no two people see the same thing, does the company still feel like one company? Netomi President Justin Wexler spoke to this when describing his vision of the agentic web, in which a person enters a digital world that responds to them and draws on the knowledge and judgment of the entire enterprise. He said: "Every customer has a unique experience, but they're all interacting with the same brand, grounded in its knowledge, values, and policies." Wexler was describing what he expects a brand's website to look like a few years from now. Netomi's ADX Studio, its Agentic Digital Experience product, lets a whole site adapt to each customer as they browse while staying inside the brand's policies.